**Questions and answers: major actions in the claude-for-legal written-consent skill**

*What does the skill do?*
The `written-consent` skill, in the corporate-legal plugin of Anthropic's claude-for-legal repository, drafts unanimous written consents so that a board or committee can act without a meeting. It is designed for day-to-day consents with direct precedents.

*When does it decide that an action is major?*
Classification happens before the precedent search. Every action is labelled either "Routine — direct precedent likely" or "Review flag — major one-off, outside counsel prudent".

*Which deals and financings earn the review flag?*
M&A transactions do, whether acquisitions, mergers, asset purchases or investments. So do new financing rounds or debt facilities, equity issued to a new investor, and change-of-control provisions or triggers.

*What else is flagged?*
The category also takes in material real estate transactions; dissolution, winding down or a bankruptcy filing; and approval of an agreement that itself needs board approval under the company's charter or stockholder agreements. A catch-all covers any action that will appear as a board approval exhibit in a future financing or M&A data room.

*What does the user see for a flagged action?*
Before any drafting, the skill tells Claude to display an "Outside counsel review recommended" warning. It names the action type, says a precedent-adapted draft may not be sufficient for a major corporate action, and suggests having outside counsel review before circulation. It ends by asking, "Want me to proceed with a draft anyway?"

*Is the warning a block?*
On its own it is not, and the user can confirm and continue. The skill does stop when a major action comes with a request to sign the same day, until the user chooses to route the draft to outside counsel or says which outside counsel already reviewed and when.